**Where the tokens go in a tool-heavy agent**

Short replies and long inputs can make an agent's usage lopsided. In one 37-turn run, the model never wrote more than 372 tokens in a turn and sometimes wrote as few as 56, yet it received between 1,537 and 9,475 tokens each time. Nearly all consumption was therefore on the input side. The run had `claude-sonnet-4-6` handle 5 support tickets through `client.beta.messages.tool_runner`, a beta method of the Anthropic Python SDK, without compaction (summarizing the history). It is the baseline of the Claude Cookbook tutorial "Automatic context compaction", dated November 24, 2025.